**Matching client and server spans, and separating workspaces**

Several workspaces can send Claude traces to one shared observability backend, and Anthropic Python SDK OpenTelemetry spans make them separable through `anthropic.organization.id` and `anthropic.workspace.id`. A different need is identifying a single request, either for a support conversation or to line up the SDK's span with the Claude API's server-side (`SERVER`) span, which is available only on the Claude API and delivered via a Console destination. The join key for that is the `request-id` response header, recorded on the span as `anthropic.request.id`. Names can change between versions while tracing remains in beta.